Before SQL can be written from a plain-language request, six questions need answers. Which fields belong in the result? What conditions limit the data, such as time ranges, segments or statuses? Are there GROUP BY operations, counts, sums or averages? Must several tables be combined? How should rows be sorted? Is a top-N or a sample required? Claude is told to extract these output columns, filters, aggregations, joins, ordering and limits in the first step of the `/write-query` skill in Anthropic's Data Analyst plugin.